**Where does DirectoryAdded hook output go?**

*My Claude Code DirectoryAdded hook returns a `systemMessage`. After `/add-dir`, Claude suddenly answers without being asked, yet when our SDK client adds a repo I see nothing at all. Why the difference?*

The handling depends on `source`, the input field that says how the directory was added.

With `slash_command` (you typed `/add-dir`), a returned `systemMessage` or a hook failure goes to Claude. It reads the message value and the number of failures, then replies without waiting for your next prompt. Only that reply is visible to you, and the complete failure output is written to the debug log.

With `register_repo_root` (the SDK control request), Claude Code writes both the `systemMessage` output and any failure output solely to the debug log, so look there.